**Q: First week with the Claude API. Is there a list of which request parts are eligible for prompt caching, and do I have to tag each one?**

A: Most blocks qualify:

- Tool definitions in the `tools` array
- Content blocks in the `system` array
- Text messages in `messages.content`, in user and assistant turns
- Tool use and tool result blocks, in user and assistant turns
- Images and documents, in user turns

Tagging is optional. Each element can be cached by marking it with `cache_control`, or automatically through one top-level field, as in this Python call:

```python
client = anthropic.Anthropic()

response = client.messages.create(
    model="claude-opus-5-6",
    max_tokens=1024,
    cache_control={"type": "ephemeral"},
    system=long_system_prompt,
    messages=conversation,
)
```

Here `long_system_prompt` and `conversation` are your own variables, and the breakpoint goes on the last cacheable block.